**Q: Am I right that Jamf thinks Claude Cowork could take on the work of internal provisioning web apps?**

Yes, that is the view of Jamf software engineer Nick Benyo. Asked by Anthropic about untapped potential, he named structured workflows as the big opportunity. He has worked with teams that have full React web apps dedicated to provisioning resources and spinning up pipelines, usually with an entire team building and maintaining them. Benyo called these a natural fit for Claude Cowork and a stronger case than Jamf's performance self-evaluation skill. His reasoning was that the React workflows are rigid and break when something goes wrong or a step doesn't apply, while "Cowork is adaptive by default."